**If interleaved thinking isn't active, is my agent limited to a single tool call per turn?**

No such limit exists. Claude can chain tool calls on the Claude API with interleaved thinking or without it. Interleaving affects one thing, which is where thinking blocks appear, such as between one call and the next. It covers both kinds of tool: client tools, whose results you send back in a user message, and server tools. The server tool case changes what a parser sees, because a single response can contain thinking blocks between its calls. Whether thinking follows a tool result depends on the thinking type. Adaptive thinking does so when the result calls for it, while extended thinking (deprecated) needs a beta.